A developer adds a Cancel button to a website-testing product. After a click, his interface announces the run is over, but the job's status reads `stopping` and a tool is briefly still active. He suspects a bug.

This is the default behavior of the stop call in self-hosted Claude Managed Agents (beta), `POST /v1/environments/{environment_id}/work/{work_id}/stop`. The work item, the queue entry for the session, first moves to `stopping`. The worker handling the session notices on its next lease heartbeat, the keep-alive call that the worker helpers make. It then cancels the session's in-flight tool calls and confirms the shutdown, and only afterward does the item become `stopped`. His interface can show "cancelling" for `stopping` and reserve "cancelled" for `stopped`. One exception applies: a Python SDK worker can't cancel a synchronous custom tool defined with `@beta_tool`.